Who decides that 300 contracts get processed in parallel? In Claude Managed Agents (beta) with dynamic workflows enabled, the agent does. It reads the task description, authors the workflow, and chooses whether to launch a run, guided by its system prompt. Client code has no API call for launching the run directly. The way for an application or user to influence the choice during a session is plain language, either describing the job or explicitly requesting a run, and both are sent as a `user.message`.